Priya, a graduate student, has an email from her landlord about a plumbing visit. She opens the Claude app on her iPhone and types, "Look at his last email and answer it." That request won't work as written, because Claude for iOS does not read existing messages or emails. It only creates new content.

Drafting is what fits, and it is available on all Claude plans. Priya puts the details in her request: "Draft an email to my landlord saying Tuesday at 3 PM works for the plumber." Claude prepares the email and shows a preview. She taps the message card to open Mail, reviews the pre-filled content, and sends it as she normally would. Drafting messages and emails requires no permissions, since it uses the device's built-in sharing system.